The commerce-architecture skill of the commerce-builder Claude Code plugin warns against two ways of misplacing a rule in a commerce agent. One is putting a rule that applies on most turns into a skill, which is loaded only on demand; such a rule belongs in the static prompt. The other is putting a rule for a single tool into the prompt; that rule belongs in the tool's own description, built by `build_tools` in each role's `tools/registry.py`.